**Q: Are there real numbers on how much faster warming Claude's prompt cache during typing makes things?**

The Claude Cookbook's speculative prompt caching demo, published May 15, 2025, reported a direct comparison using about 150k tokens of SQLite b-tree source as context. Speculative caching there meant sending a 1-token request to fill the cache while the simulated user typed.

| Measure | Standard prompt caching | Speculative caching | Improvement |
|---|---|---|---|
| Time to first token | 20.87 s | 1.94 s | 90.7% |
| Total response time | 28.32 s | 8.40 s | 70.4% |

The first token arrived 18.93 seconds sooner and the full answer 19.92 seconds sooner. These figures came from that demo's runs with that context size, and the clock started when the question was sent to the API.